Claude can sign in to a website and act for you there without checking first, and it can go on doing so even after you lose your passkey, because the stored password is encrypted with a key held by Anthropic. That is the behavior of a saved login set to "Always allow," which covers only the site it was set for. Reserve it for sites where that much autonomy is acceptable to you. Saved logins are in beta, gradually reaching Pro, Max, and Ultra plans in the US.